**Q: Server-side clearing doesn't fit our architecture. What can our own code still do to shrink history on a Claude model that enforces preserved thinking?**

On Claude API models that run the preserved-thinking check, which compares the conversation as sent, two client-side reductions stay valid:

1. **A compaction that replays nothing earlier.** Replace the history with one summary message.
2. **A prune followed by dropping thinking.** Shorten the earlier turns, then remove every thinking block that comes after the change. You lose that reasoning.

Pruning earlier turns while keeping the later thinking blocks is not valid, because the rewrite invalidates every one of them. Anthropic's Preserved thinking page says which models run the check and governs which history edits are allowed.